A volunteer coding for a community choir's rehearsal site needs a unique value to attach to each Zoom login redirect. Using the current time seems convenient to her, since it changes constantly.

The Zoom plugin, a partner-built Claude plugin in anthropics/knowledge-work-plugins, lists that choice as a common mistake on its OAuth state-parameter page. The value is the `state` parameter, which protects against Cross-Site Request Forgery (CSRF), and an attacker can predict a timestamp. The state should be cryptographically random instead. The page contrasts the two:

```javascript
// ❌ WRONG: Predictable state
const state = Date.now().toString(); // Attacker can predict!
```

```javascript
// ✅ CORRECT: Cryptographically random state
const state = crypto.randomBytes(16).toString('hex');
```

She loads the module with `const crypto = require('crypto')` and replaces her timestamp line with the second version.